A former school administrator has spent months looking for a programmer to join her as a partner, and her product is still unbuilt. Anthropic's "The founder's playbook: Building an AI-native startup" notes that building software used to require a technical co-founder, a contract dev shop, or a long enough runway to hire an engineering team. It presents agentic coding as the change, describing it as "the engineer who's always available, never blocked". The method, according to the playbook, is that a founder describes what they want to build in plain language and directs AI to generate, test, debug and refactor a production-grade codebase. Anthropic says this happens at the speed and scale of a full engineering team, and that agentic coding tools now allow every aspiring founder to work this way.